Computer science student Amara is following notes from a classmate that say to type `/fork` in Claude Code, but another friend calls the command something else. She also keeps scrolling up and drag-selecting text to grab an answer from a few replies ago.

Claude Code 2.1.77 (March 17, 2026) explains the first puzzle and fixes the second. It renamed `/fork` to `/branch` and kept `/fork` working as an alias, so both her classmate and her friend are right.

The release also gave `/copy` an optional index: `/copy N` copies the Nth-latest assistant response. To grab the third-latest reply, Amara types:

```
/copy 3
```

The number counts back from the most recent assistant response, and it can be left off because the index is optional.